Tax season has ended, and an accounting firm wants its filing helper to stop taking new clients while a dozen late filers finish conversations already open. The lead developer also wonders whether the same helper can be switched back on next spring.

ArchiveAgent in Claude Managed Agents (beta) covers the first wish and rules out the second:

```http
POST /v1/agents/agent_abc123/archive
anthropic-version: 2026-10-21
anthropic-beta: managed-agents-2026-04-01
x-api-key: <key>
```

The agent, meaning the saved configuration, turns read-only. Sessions that already use it continue, so the late filers are unaffected, while new sessions cannot reference it. Archived is the terminal state and no unarchive operation exists, so the firm would need a new agent from CreateAgent (`POST /v1/agents`) next spring. In Python and TypeScript the method is `client.beta.agents.archive`.